A customer who holds their own bucket, and perhaps a key, does not carry them along when a platform moves the customer's traffic off Enterprise Frontier Safeguards (EFS) on Claude Platform. Both stay attached to the customer's linked workspace. The moved requests fall under different storage, retention, and Anthropic Human Review settings, which belong to the place now handling them: the workspace without EFS.